**Grading the Severity of Adverse Events in the NIH/FDA Protocol Template**

Anthropic's anthropics/healthcare GitHub repository includes the clinical-trial-protocol skill, whose asset `FDA-Clinical-Protocol-Template.md` is a suggested protocol format for NIH-funded Phase 2 and 3 trials run under an FDA Investigational New Drug (IND) or Investigational Device Exemption (IDE) application. The template's example text defines an adverse event (AE) as any untoward medical occurrence associated with the use of an intervention in humans, whether or not it is considered intervention-related.

Section 8.3.3, "Classification of an Adverse Event", explains how AEs are classified. Nothing is written directly beneath that heading. The content belongs under its subheadings, which include 8.3.3.1 Severity of Event and 8.3.3.2 Relationship to Study Intervention.

On severity, the template directs that the study clinician assess every AE using a grading system defined in the protocol, and that the protocol describe the grading method. Many toxicity tables are available and can be adapted to different study designs. The choice of table or severity scale should be made in consultation with the study Medical Monitor.

For AEs that the protocol-defined system does not include, the example text supplies three levels, which authors customize as needed:

- **Mild** events require minimal or no treatment and do not interfere with the participant's daily activities.
- **Moderate** events bring a low level of inconvenience or concern with the therapeutic measures and may cause some interference with functioning.
- **Severe** events interrupt usual daily activity, may require systemic drug therapy or other treatment, and are usually potentially life-threatening or incapacitating.

The example ends with a caution that the term "severe" does not necessarily equate to "serious". Serious adverse events have their own definition in section 8.3.2, based on outcomes such as death, a life-threatening event or inpatient hospitalization.